Low cache hit counts in a Claude batch job can come down to how long the job runs. Requests submitted through the Message Batches API commonly finish somewhere between 5 minutes and 1 hour, a range that starts where the default 5-minute cache lifetime ends. Prompt caching offers a longer lifetime that typically suits this range better and can help raise hits, although they stay best-effort: the 1-hour cache.